`ZoomCobrowseSDK.init(settings, callback)` initializes the Zoom Cobrowse SDK on the customer's page. It takes a settings object and a callback, and the callback is passed an object with `success`, `session` and `error`. In the Zoom plugin's customer support co-browsing guide (anthropics/knowledge-work-plugins), the page checks `success` and, when it is true, saves `session` in a variable named `sessionRef`. The session object is what the page attaches event listeners to and what it starts later.

```javascript
let sessionRef = null;

ZoomCobrowseSDK.init(settings, function({ success, session, error }) {
  if (success) {
    sessionRef = session;
  }
});
```